**After upgrading for Claude API version 2026-10-21, lots of `Type` enums vanished from my SDK. Did the wire format change?**

No, the JSON that the SDK sends and reads is the same. The change is in the C#, Go, Java, PHP, and Ruby SDKs. Earlier versions gave a required field with only one possible value its own single-member enum type. Those fields are now constants, and the enum types are removed. Nearly all of them are the `type` of a Managed Agents beta class.

Optional fields are the exception and keep their enum. Examples include the `type` of `BetaManagedAgentsBashToolConfigParams` in Java, `Anthropic\Beta\Environments\BetaPackages` in PHP, and `Anthropic::Beta::BetaManagedAgentsGlobToolConfigParams` in Ruby.